**Q: An approval step pauses my Claude agent, sometimes for a coffee break and sometimes overnight. Does the 1-hour cache help?**

Loops that wait on humans between turns are what the Claude API's 1-hour prompt cache duration is for, but it has a price: writes cost 2x instead of the default's 1.25x. It pays only through the cache misses it prevents.

Overnight pauses prevent none. On gaps longer than an hour, the 1-hour duration costs more than the default. For pauses well short of an hour, compare it with a `max_tokens: 0` keep-alive request, which can be cheaper, more so where the model's cache reads are cheapest. Decide from how your start-to-start gaps between requests are distributed across those cases.